Anthropic's "Building AI agents for financial services" (October 30, 2025) names four requirements for managing real-time risk with AI agents. Reasoning must be transparent, so that financial professionals can validate it and explain it to clients. Complex or ambiguous financial situations need clear escalation pathways. Advisors need override capabilities that let them reject AI recommendations when client circumstances warrant. Finally, fail-safe defaults must put customer protection ahead of operational efficiency.